Task 5 (Report Assembly) of the initiating-coverage skill, from Anthropic's financial-services repository, has a rule for missing inputs. If any of Tasks 1, 2, 3 or 4 is not complete, Claude is told to stop immediately and inform the user which tasks need to be finished first. The instructions bar it from creating placeholder content, substituting missing sections or assembling an incomplete report, since the report "requires ALL inputs to be publication-ready."